**Quick Start Path of the `video-sdk/windows` skill**

The Quick Start Path is the order that the Zoom plugin's `video-sdk/windows` skill (anthropics/knowledge-work-plugins) recommends to developers new to the Zoom Video SDK for Windows. Step 0 is the overview, `windows.md`. Step 1 is the architecture pattern. Step 2 fixes build errors involving SDK header dependencies and required include order. Step 3 implements JWT authentication and session join. Step 4 fixes callback issues with the Windows message loop. Step 5 implements video, comparing the SDK-rendered Canvas API with the Raw Data Pipe. Step 6 is troubleshooting with a diagnostic checklist and error code tables.